A bookshop's system has no way to run marketing campaigns, and its developer wonders whether to strip that tool out. The owner, meanwhile, wants to see later which employee changed what. The merchant agent in anthropics/commerce-agents covers both points.

When a system does not support a kind of change, the code raises `ChangeNotApplicable`, defined in `merchant_agent/changes.py`, and the executor relays it. The tool stays registered, so the developer leaves `stage_campaign` in place and has the unsupported change raise that error.

For the owner's question, applied and discarded changes stay queryable as the audit trail. Each one is stamped with the operator taken from `MerchantSessionContext.operator`. A production host derives that value from its authentication, so the developer should fill it in from the bookshop's sign-in.